Over three months, Rosa has changed the prompt in her nonprofit's Claude API volunteer assistant more than a dozen times. The replies read differently after each edit, yet she cannot say whether today's version beats the first one or merely sounds new.

A systematic prompt evaluation workflow is meant for this uncertainty. She gathers sample inputs that represent real requests, merges each into her prompt, sends them to Claude, and has a grader score every response, typically from 1 to 10. The average becomes that version's score, and each later edit goes through the same process. This removes guesswork from prompt engineering. When the average rises after a change, Rosa has grounds for confidence that the edit is an actual improvement rather than just another variation.